**How does the Claude API build the address that it sends OpenTelemetry traces to? I want to set up routing on our gateway to match.**

By default, it takes the destination's **OTLP endpoint URL** and adds `/v1/traces`. Never type that suffix into the field yourself. The base URL may carry a path prefix, so entering `https://gateway.example.com/otlp` sends traces to:

```text
https://gateway.example.com/otlp/v1/traces
```

The optional **Traces endpoint URL**, under **Advanced** in the **Traces** section of the Claude Console form, replaces that address. It takes a full URL such as `https://gateway.example.com/custom/traces`, and the API uses it instead. Its host must match the host of the **OTLP endpoint URL**. Set it when your gateway receives traces at a path other than the base plus `/v1/traces`.